A team moves its overnight report generator to a different organization on Claude Platform, one that has HIPAA readiness enabled. The generator lets Claude start slow database exports and collect their output in later turns. The code is unchanged, yet the Messages API now returns a 400 `invalid_request_error` containing `not available for HIPAA-configured organizations`.

The exports use async tools, meaning that a request has the wait tool, a running result, or a late result. Async tools aren't available to an organization with HIPAA readiness enabled, so the API rejects the request before it calls Claude.

The fix is to turn the async calls into ordinary calls, each with one final result. The team ends every running export, replaces each call's first result in `messages` with one final result containing the output, deletes the late results, and removes the wait tool from `tools`.